"Can we even read replies in our traces?" a developer asks while debugging a greeting-card verse writer. Her company already has zero data retention with Anthropic, and she assumes that rules out exporting conversation text.

It doesn't. Full content, the Claude OpenTelemetry mode that adds model prompts and responses to trace spans, remains available under zero data retention. For Messages API requests, the Claude API holds the exported content only in memory until it has delivered it to the destination. After delivery, her observability platform stores it under its own access and retention settings, which she should check against her organization's requirements.

Claude Managed Agents is a different case. It isn't eligible for zero data retention, and using OpenTelemetry leaves its data retention as it was.